A gadget-buying assistant runs on Claude Haiku 4.5, and its product manager wants a footer telling shoppers how recent the assistant's built-in knowledge is. The developer finds two dates for the model, five months apart, and has to decide which belongs there.

The two dates measure different things. Feb 2025 is the reliable knowledge cutoff of Claude Haiku 4.5, meaning the date through which what the model knows is most extensive and reliable. Jul 2025 is its training data cutoff. For a statement that shoppers will lean on, Feb 2025 is the appropriate date, since it is the one tied to reliability. A phone released in May 2025 falls before the training data cutoff but after the reliable knowledge cutoff, so the developer should put details about such products into the prompt.